**Python: my tool returns a dict like `{"event_id": "evt_123", "status": "created"}`. What exactly do I send to Claude?**

Wrap it in a `tool_result` block, the content block that reports a tool's output to the Claude API. For a successful call, it has three keys:

```python
import json

result = {"event_id": "evt_123", "status": "created"}

tool_result = {
    "type": "tool_result",
    "tool_use_id": block.id,
    "content": json.dumps(result),
}
```

Here `block` is the `tool_use` block from Claude's response that you are answering, so `block.id` links the output to that specific request. `json.dumps` serializes the dict into a string for `content`. A success needs no extra flag, since `is_error` is the only thing that distinguishes a failed result. The block then goes into a list that becomes the content of a `user` message.